**Q: `external` vs `internal` under `safeguards_storage` in `anthropic_beta_workspaces`: what's the difference?**

Both describe the destination of the data that Anthropic's safeguards systems retain for a Workspace, as reported by the Anthropic Terraform provider's `anthropic_beta_workspaces` data source under `items.inference_data_privacy.safeguards_storage`.

With `external`, the data is sent to External Storage, specifically the one that `external_storage_id` names. With `internal`, there is no External Storage. The data goes to Anthropic's storage or, when you are on a cloud provider's platform, to that provider's storage, so `internal` does not always mean storage held by Anthropic. A recent change may not have taken effect yet. These attributes are read-only, and Terraform reads their parent `inference_data_privacy` only if `efs-2026-10-01` is in `betas`.